**I updated our Claude Tag Bundle's instructions, but a session that was already underway doesn't seem to have picked them up. Is there a delay I should wait out?**

Waiting won't help for that session. A running Claude Tag session keeps the Bundle instructions that it started with, so a change sent through Update Bundle doesn't reach sessions already in progress. Seeing the old instructions at work there doesn't mean that your update failed. To test the new text, use a session that begins after the update instead of the one that was open. Update Bundle is part of the Claude Tag API, which is in beta and offered to Claude Enterprise organizations only.